During consolidation, Marco, a senior accountant at a group with several subsidiaries, needs to post a small adjustment at the group level and another small one that corrects an earlier period. Both amounts are well under $50K, so he assumes his accounting manager can sign off.

The typical approval matrix in the journal-entry-prep skill, from Anthropic's finance plugin, says otherwise. Top-side or consolidation entries are approved by the controller or above at any amount, and so are out-of-period adjustments. The under-$50K tier that sends entries to the accounting manager is listed for non-recurring or manual entries, while these two entry types have their own rows with no amount threshold. Marco should therefore route both entries to the controller or someone more senior, bearing in mind the skill's note that each organization sets its thresholds by its own materiality and risk tolerance.